`deletion_protection` is an optional boolean argument of `anthropic_beta_environment`, a resource in the Anthropic Terraform provider. It controls whether Terraform refuses to destroy or replace the environment, actions that would delete it. The default is `true`. To destroy or replace the environment, the user sets the argument to `false` and applies that change first.

```terraform
resource "anthropic_beta_environment" "example_beta_environment" {
  name                = "python-data-analysis"
  deletion_protection = false
}
```